An on-demand compaction request on the Claude API (beta `compact-2026-09-04`, field `"compaction": {"type": "summarize"}`) asks for a summary of earlier messages. The API rejects it when the last assistant turn in those messages is still waiting on a tool result. An agent that is partway through a tool call sends the tool results first and requests the compaction afterward.